Writing the manifest for an MCPB bundle, which ships a local stdio MCP server with its runtime so that users can install it without Node or Python, means knowing which fields schema v0.4 accepts. The JSON schema itself is `github.com/anthropics/mcpb/schemas/mcpb-manifest-v0.4.schema.json`. A field-by-field description validated against that schema is kept in anthropics/claude-plugins-official on GitHub, where the `mcp-server-dev` plugin's `build-mcpb` skill carries it as the reference file `manifest-schema.md`.